Getting a second person to review code from Claude Tag takes two GitHub branch protection settings: two required approving reviews, and dismissal of stale approvals when new commits arrive. A single required review guarantees a human approval, but that human can be the one who asked Claude Tag for the change. GitHub bars only a pull request's author from approving it, and the author is the Claude GitHub App. This differs from Legacy, the earlier Claude in Slack, where the requester authored the pull request and so couldn't approve it.